Consider an invoicing tool whose input holds a customer object, a list of line items and several fields that may be left out. A JSON Schema describes that shape, but a few real, valid inputs show Claude more directly how a call should look. Complex tools like this one, along with tools whose parameters must follow an exact format, benefit most from worked samples. The Claude API accepts such samples through `input_examples`, an optional field on the tool definition, available on user-defined tools and some Anthropic-schema client tools.